**Q: What should I measure while migrating subagents into one agent? New to evals.**

Anthropic's October 2026 guidance for agents built on Claude Platform suggests starting by grading the agent's final message against a rubric, which tracks answer quality. While an orchestrator still exists, also track routing accuracy, meaning whether the orchestrator picked the right subagent. After a subagent has been folded into the main loop, that question changes: check whether the agent loaded the right skill or called the right tool. Over time, Anthropic advises working toward task-completion evals, because task completion matters most when you are comparing architectures.